**Q: Am I right that the Kindora plugin for Claude is supposed to draw on actual funding data when it helps you find funders?**

That matches what the Kindora Funder Discovery listing on the Claude marketplace says. It describes the plugin as "helping nonprofit leaders discover aligned funders faster, with real data on who funds causes like yours." Two claims sit in that wording. One concerns speed: finding aligned funders, meaning those who support causes similar to the nonprofit's own, is said to go faster. The other concerns the basis for the results, which the listing calls real data on who funds such causes. For scale, the listing cites 168,000+ foundations and millions of grant records. It gives no measurement of how much faster discovery becomes.